**Q: Hi! Learning the Claude API in C#. I guessed `AnthropicPermissionDeniedException` for a 403 and it doesn't exist. What's the full list for mistakes on my side?**

The 403 class is `AnthropicForbiddenException`. Here are the client-error classes in the Anthropic C# SDK:

| Status | Class |
|---|---|
| 400 | `AnthropicBadRequestException` |
| 401 | `AnthropicUnauthorizedException` |
| 403 | `AnthropicForbiddenException` |
| 404 | `AnthropicNotFoundException` |
| 422 | `AnthropicUnprocessableEntityException` |
| 429 | `AnthropicRateLimitException` |

Your guess follows the naming in the other SDKs, where 403 is `PermissionDeniedError` (Python, TypeScript, Ruby) or `PermissionDeniedException` (Java, PHP). Each of the six C# classes also inherits from `Anthropic4xxException`. If you catch that parent, place it after the specific classes you handle differently, because clauses go from most specific to most general.